**Q: Our process died while a custom tool was running. We saved the call ID beforehand but have no output, and the Managed Agents session is still waiting. What do we send from C#?**

Send an error result saying that the outcome is unknown, and don't run the tool again. In Claude Managed Agents (beta), a stored ID means that the call may already have started, and a call must never start twice. The agent reads the text that you send:

```csharp
BetaManagedAgentsEventParams result = new BetaManagedAgentsUserCustomToolResultEventParams
{
    CustomToolUseID = call.ID,
    Content = [new BetaManagedAgentsTextBlock { Text = $"{call.Name}: the outcome of this call is unknown." }],
    IsError = true,
};
await client.Beta.Sessions.Events.Send(session.ID, new() { Events = [result] });
```

Had you stored the output as well, you would resend that output as the result for the same call ID.